To find out whether a dataset holds the integer counts that scvi-tools needs, compare the values in the AnnData matrix `adata.X` with their integer-cast versions using NumPy's `allclose`. Printing the shape, dtype, minimum and maximum of the data completes the inspection. This check, run right after loading the file with scanpy, is the first step of the data preparation reference in the scvi-tools skill of Anthropic's Bio-Research plugin.

```python
import scanpy as sc
import numpy as np

adata = sc.read_h5ad("data.h5ad")
np.allclose(adata.X.data, adata.X.data.astype(int))
```